**"What applies in a channel" as a debugging check**

The read of what applies in a channel gives two pieces of information: each setting, and where that setting comes from. That makes it the check to run when debugging the current settings of a channel with the Claude Tag API. The API is in beta, requires the header `anthropic-beta: experimental-claude-tag-2026-10-21`, and is available to Claude Enterprise organizations only.